Ingrid knows what has to change in her bike-sharing company's fleet dispatch agent, because the report on its risky session recommends a fix. She hasn't decided whether to make the edit herself or hand the work to a coding assistant.

A risk detection finding in Claude Managed Agents supports both choices. Clicking **Open agent** lets her change the agent by hand. The alternative is under **Fix with Claude Code**: **Show full prompt** displays the prompt so that she can read it first, and **Open in** sends the prompt to Claude Code.

Whichever route she takes, existing sessions keep the tools that they started with, so she still has to update those sessions after the fix.